**Q: Enterprise plan, custom roles. Which permissions do people need before their standalone Claude Design work moves to Claude?**

Each project owner's role needs Artifacts. Someone who owns a design system needs Design systems in their role as well. If the organization has the HIPAA-ready configuration, each project owner's role also needs Design. The role editor lists these permissions under Artifacts.

When a role is missing one of them, that person's projects and design systems stay in standalone Claude Design until the role is fixed. After fixing it, click "Move what's left" in the banner or in the Claude Design menu on the Artifacts page. Do this before December 14, 2026, when the standalone version closes.